**Q: The GCP example for Claude apps gateway signs everyone in with Google Workspace. We don't use Workspace for logins, so I guess we can't follow it?**

You can follow it. Google Workspace is only the example identity provider (IdP), meaning the service that authenticates your developers when they sign in to the gateway. Claude apps gateway works with any IdP that is compliant with OpenID Connect (OIDC). To swap providers, you change the `oidc` block of `gateway.yaml` and nothing else. The rest of the Google Cloud deployment stays the same: Cloud Run or GKE for compute, Cloud SQL for PostgreSQL as the store, and Google Cloud's Agent Platform as the model upstream. The gateway's identity provider setup guide has the details for each IdP.